**Our Ruby cleanup job needs to run some code between pages of Claude message batches, such as printing a progress line. `auto_paging_each` hides the page boundaries. What else is there?**

Drive the paging yourself with two methods that the Anthropic Ruby SDK puts on a page object. `#next_page?` tells you whether another page exists, and `#next_page` returns it:

```ruby
anthropic = Anthropic::Client.new
page = anthropic.messages.batches.list(limit: 20)

loop do
  page.data&.each { |batch| puts(batch.id) }
  puts("finished a page")
  break unless page.next_page?
  page = page.next_page
end
```

Each pass handles the items in `page.data`, stops if nothing follows, and otherwise swaps in the next page. This gives more granular control than `auto_paging_each`, which fetches more pages automatically as you iterate.